**Q: I keep getting lost among all the interfaces in the Zoom Video SDK for Linux. Is there some rule of thumb for where to look?**

The Zoom plugin's singleton-hierarchy guide sorts tasks into three navigation patterns, chosen by what you want to happen.

- **Doing something yourself:** find the helper, a feature object obtained from the SDK, that controls it. Starting your video is `getVideoHelper()->startVideo()`.
- **Receiving something from others:** subscribe to user pipes, the per-user objects for raw video and share data, or implement delegate callbacks. Examples are `user->GetVideoPipe()->subscribe()` and `onChatNewMessageNotify()`.
- **Injecting custom data:** set virtual devices in the session context, and do it before joining. A custom microphone is `session_context.virtualAudioMic = new MyMic()`.

The guide labels these patterns "Feature → Helper", "Receive Data → Pipes" and "Virtual Devices → Session Context".